**One Terraform command, one token exchange, right?** That was my mental model, so I configured our GitHub Actions job with the federation environment variables for the Anthropic provider. Now `terraform apply` fails. What did I get wrong?

The count. A single `terraform apply` connects to the Claude API twice: once to plan and once more to apply. By default, the API accepts a GitHub Actions identity token only one time, so the first connection uses it up and the second has nothing valid to present.

Switch from the federation environment variables to a federation profile. That's a JSON file saved as `configs/<name>.json` in the configuration directory and chosen with `ANTHROPIC_PROFILE`. A profile saves the access token, and the second connection uses that saved token.